A contractor joins a hotel-housekeeping software company to put an agent on its servers. He has never run an agent on Anthropic's side, and he has heard that another team at the company may already be approved.

Self-hosted Claude Managed Agents, in which you host both the service and the sandboxes, is available by request. There are two cases. If the company has no access yet, it contacts its Anthropic account team to request it. If the contractor belongs to a Claude Console organization that already has access, he signs in to the Claude Console at https://platform.claude.com and switches to that organization.

His lack of experience with the hosted service, which is the service as Anthropic runs it, is not a blocker. Using it first is not required. To get oriented, he can read up on the core concepts: agents, environments, sessions, and events.